**`media_type: "application/pdf"` and the base64 document block**

`"application/pdf"` is the `media_type` of a base64 PDF source in Claude's Messages API. It sits inside `source` with two companions: `"type": "base64"` and `data`, the encoded file. In Python, the encoded string comes from `base64.standard_b64encode` applied to the PDF's raw bytes, then decoded as UTF-8.

```python
import base64

pdf_data = base64.standard_b64encode(raw_bytes).decode("utf-8")

block = {
    "type": "document",
    "source": {
        "type": "base64",
        "media_type": "application/pdf",
        "data": pdf_data,
    },
}
```

Here `raw_bytes` stands for the unencoded contents of the PDF.